# Worked example: how far workspace trust reaches in Claude Code

Priya accepts Claude Code's workspace trust dialog in three places. Claude Code keys and stores each approval according to where she started it.

**Inside a git repository.** She runs `claude` in `~/src/shop/api`, a subdirectory of the repository rooted at `~/src/shop`, and accepts. The trust is keyed on `~/src/shop`, so starting in `~/src/shop/web` is covered too, and checking out another branch changes nothing. A worktree of this standard clone resolves to the main checkout's root. The submodule at `~/src/shop/vendor/lib` is a nested git repository, so the trust doesn't apply there.

**Outside any repository.** She starts Claude Code in `~/scratch` and accepts. Here the key is the starting directory, and the trust applies in subdirectories such as `~/scratch/notes`. A project cloned into `~/scratch/demo` is excluded as a nested git repository. In an interactive terminal session, `notes` counts as a folder whose parent she trusted, which is a narrower status: allow rules and additional directories in `~/scratch/notes/.claude/settings.json` are not covered by it.

**In her home directory.** She accepts the dialog in `~` itself. Claude Code doesn't save that trust.

Later she launches a background session in the untrusted clone:

```bash
cd ~/scratch/demo
claude --bg
```

Claude Code checks trust for a background session's directory before starting or restarting it. At a terminal, Priya sees the dialog, and the session begins once she accepts. The same command in a script, or anywhere a dialog can't appear, exits with a `Workspace not trusted` error.